When you can't select Enterprise Frontier Safeguards (beta) for a workspace on Claude Platform on AWS, first check whether its card is visible in the Claude Console. No card in sight means you should reach out to your Anthropic account team. A card that's visible but flagged carries its own explanation, covering both the reason and the next action. You read it in the tooltip of the card's **Ineligible** badge.